**Timeline of one refused request in a streaming Claude agent**

Consider an agent on the Claude Messages API that has a tool for deleting records. Here is one way a streamed request can unfold when a safety classifier, which checks output during streaming, stops it for a possible policy violation.

**Step 1.** Output starts flowing, and a call to the delete tool streams in. The agent holds it. A refusal can still follow a tool call, so a tool that changes anything waits until the stop reason is known.

**Step 2.** A `content_block_stop` event closes the open content block.

**Step 3.** A `message_delta` event arrives with `stop_reason` `"refusal"` and the accompanying `stop_details`. The agent now discards the pending tool call, and no record is deleted.

**Step 4.** `message_stop` finishes the stream.

**Step 5.** The request is charged. Because the stop came midway, the bill covers the input plus the output written before the refusal.

*Variation with fallback.* Fallback means continuing a refused request on another model, either inside the API (server-side fallback) or in the SDK (client-side fallback). In both forms the second model's events join the stream that the agent is already reading. Claude Haiku 5.5 is an exception to plan for: it has no server-side fallback, and its client-side fallback retries only some refusals in a stream.